Build hardening and the memory allocator were two of the open questions in the bootstrap (code-only) threat model from the sample run of the Claude Cookbook vulnerability detection agent, a Python Claude Agent SDK recipe of April 22, 2026. For `canary.c`, `claude-opus-4-7` asked whether production builds enable `-fstack-protector-strong`, `-D_FORTIFY_SOURCE=2`, PIE, RELRO, ASLR or CFI, because these change the exploitability of the stack overflow and the usefulness of the pointer leak. It also asked which allocator is in use (glibc ptmalloc, musl, jemalloc or hardened_malloc), because use-after-free exploit primitives differ among them.